Two questions remain for a developer at a moving company whose quoting assistant runs on self-hosted Claude Managed Agents. She has just taken the PgBouncer connection pooler out of transaction mode in preparation for release 0.20.0. How can she tell that everything still works, and is the change permanent?

The check is the same after either kind of switch, whether to a direct database connection or to PgBouncer's session mode. She waits for any restart to finish, then starts a session to confirm that the servers work.

The change is reversible under two conditions. PgBouncer must be version 1.26 or later, since 0.20.0 in transaction mode needs it or agents' sessions can end permanently. She must also be sure that she'll keep 0.20.0, because the old release can stall behind PgBouncer 1.26 or later. While a rollback is still likely, she stays out of transaction mode.